# How to send Claude Code tool activity to an audit service

An HTTP hook (`type: "http"`) lets a team collect Claude Code events on a shared service. In place of a local shell command, Claude Code makes a POST request to a URL. These steps forward `PostToolUse` events, which fire after a tool has run.

**1. Add the hook to a settings file.**

```json
{
  "hooks": {
    "PostToolUse": [
      {
        "hooks": [
          {
            "type": "http",
            "url": "https://hooks.example.com/tool-use",
            "headers": {
              "Authorization": "Bearer $MY_TOKEN"
            },
            "allowedEnvVars": ["MY_TOKEN"]
          }
        ]
      }
    ]
  }
}
```

**2. Supply the token through the environment.** The `Authorization` header takes its token from the `MY_TOKEN` environment variable. Header values accept either `$VAR_NAME` or `${VAR_NAME}`. Claude Code fills in only the names that appear in the `allowedEnvVars` array, and every other `$VAR` reference stays empty. That is why `MY_TOKEN` is written twice, once in the header and once in the array.

**3. Build the endpoint.** A web server, a cloud function or an external service can play this role. It receives the JSON that a command hook would get on stdin, and it returns its results in the HTTP response body, using the JSON output format that command hooks use.

**4. Treat the result as a record of what happened.** By the time a `PostToolUse` hook runs, the tool has already executed. The audit service learns about the edit or command afterward, and nothing it returns can undo that action.